**Is there a dedicated refresh endpoint for signing in with Claude? I can't spot one.**

A refresh goes out as an ordinary token request. For signing in with Claude, a Beta Service whose endpoints and behavior can change, the token endpoint is `https://auth.claude.com/v1/oauth/token`. Set the grant type and pass the refresh token that you currently hold, alongside your client authentication parameters:

```
grant_type=refresh_token
refresh_token=<your current refresh token>
```

Make this call when your app needs a current ID token, the signed JWT that identifies the person. One typical reason is checking that the person's access hasn't ended. You have a refresh token only if the sign-in included the `offline_access` scope, and the refresh returns an ID token when its scopes include `openid`.